`has_more` is part of Claude Skills API list responses only under the `skills-2025-10-02` beta header, where the shape is `{ data, has_more, next_page }` and an Agent Skill's versions are listed oldest first. Without the header, lists return `{ data, next_page }`, versions come newest first, and `limit` accepts 1 to 1,000 with a default of 20. A page cursor obtained from one shape is not valid on the other.